Chiara has inherited a streaming TV ad account from a colleague who left her wine subscription company. Before planning anything new, she wants to see which groups of viewers are available to advertise to, and she wonders what Claude can look up for her.

The account is on Vibe.co, a self-serve streaming TV platform, and the Vibe.co connection exposes six audience-listing tools to Claude. A tool is a named action that the connection gives Claude, and an audience is a group that a campaign targets. The six, as named on the Claude marketplace listing, are:

- `list_crm_audiences`
- `list_company_list_audiences`
- `list_firmographic_audiences`
- `list_lookalike_audiences`
- `list_url_matching_audiences`
- `list_public_audiences`

According to Vibe.co, Claude only sees the advertisers that the user's Vibe login can access, so Chiara's own login sets what she can review.